**Getting a Python program ready to call the Claude API**

Before Python code can send a request to Claude, it needs two things: Anthropic's library in its environment and a client object. In a notebook, one cell handles the installation:

```python
%pip install anthropic
```

Outside a notebook, the same command has no percent sign: `pip install anthropic`. The client comes next, from the line `from anthropic import Anthropic` followed by `client = Anthropic()`. Later calls to the Claude API, such as `client.messages.create`, are made on that `client` variable, which is an instance of the `Anthropic` class from the `anthropic` package.